Server-sent events (SSE) is the transport behind the live event stream of a Claude Managed Agents session, and it offers no replay. A stream delivers events from the moment it is opened. When the connection drops mid-session and the client simply opens a new stream, that stream starts at "now". Everything the session emitted during the gap is absent from it, and nothing signals the loss. Recovering those events takes a separate read of the session history through `events.list()`.